**Is a "sequential workflow command" just a Claude Code slash command that runs start to finish without ever asking me anything?**

No, asking for input is part of the pattern. In the `advanced-workflows.md` reference of the command-development skill, part of the plugin-dev plugin in Anthropic's `claude-plugins-official` repository, a sequential workflow command is a slash command that guides users through a multi-step process. Four key features are listed for it: numbered steps for clarity, Bash execution for context, decision points for user input, and next-action suggestions. The reference's example, a PR review command, shows the decision point at the end, where it lists three options and closes with "Reply with your choice and I'll help complete the action."